**After running `/claude-api user-profiles`: reading the changes for Amazon Bedrock**

Claude Code's `/claude-api user-profiles` subcommand adds user profiles to a codebase, and the code it produces sends each user profile ID where the cloud platform needs it. The ID attributes a Claude request to an end customer. Knowing what correct Bedrock code looks like makes the changes quick to review.

**Python on `bedrock-mantle` (Claude in Amazon Bedrock).** With the latest client, one argument does the job, and the client writes it into the request body:

```python
from anthropic import AnthropicBedrockMantle

client = AnthropicBedrockMantle(aws_region="us-east-1")

message = client.messages.create(
    model="anthropic.claude-opus-5-5",
    max_tokens=1024,
    messages=[{"role": "user", "content": "Hello, Claude"}],
    user_profile_id="uprof_011CZkZCu8hGbp5mYRQgUmz9",
)
```

**Services on `bedrock-runtime` (Claude on Amazon Bedrock).** These use `AnthropicBedrock`, shipped in the same SDK package for Amazon Bedrock as the client above. Its name varies by language. Go code calls `bedrock.WithLoadDefaultConfig()`, C# uses `AnthropicBedrockClient`, Java uses `BedrockBackend`, PHP uses `Bedrock\Client`, Ruby uses `Anthropic::BedrockClient`, and Rust uses `bedrock::Client`. The latest version takes the ID in the same way; an earlier one needs the ID added by your code.

**Direct calls.** Look for `user_profile_id` at the top level of an `InvokeModel` body and inside `additionalModelRequestFields` in a `Converse` body.

**What the changes won't include.** The subcommand doesn't link accounts, projects or organizations. Each AWS account that sends IDs still has to be linked, by you, to the Anthropic organization that creates the profiles.